**Getting a new tunnel token from an upgrade**

Rotating the token of a Claude Platform MCP tunnel (research preview) takes one values edit and one flag when the Anthropic Helm chart has programmatic access through Workload Identity Federation. No API token needs revoking afterwards, given that federation is how the setup component authenticates. Setup re-runs on an upgrade only when forced, so the flag cannot be skipped. The value to increment in `values.yaml` is `tunnel.tokenVersion`, and the flag is `--set setup.force=true`.

```bash
helm upgrade mcp-tunnel oci://us-docker.pkg.dev/anthropic-public-registry/charts/mcp-tunnel \
  --version 2.1.0 -n mcp-tunnel -f values.yaml --set setup.force=true
```